**Claude Tag and stuck deals**

Claude Tag can help a team find deals that have stalled. In a channel with a CRM connection, ask @Claude which deals are stuck, and it can query the CRM for two things: the deals sitting at a given stage and how long each one has been at that stage. The time spent at the stage is what shows which deals are not moving.